**Q: I put a domain in the sandbox's deny list in my TypeScript Agent SDK app, and the WebFetch tool still reached it. Bug?**

That is expected behavior. In the TypeScript Agent SDK, `SandboxNetworkConfig`, the `network` field of `SandboxSettings`, applies to sandboxed Bash commands, and only when `enabled` is `true` in the parent `SandboxSettings`. Its settings, `deniedDomains` included, do not restrict the WebFetch tool.

```typescript
options: {
  sandbox: {
    enabled: true,
    network: { deniedDomains: ["example.com"] }
  }
}
```

This config stops sandboxed processes from accessing `example.com` but leaves WebFetch alone. WebFetch uses permission rules instead, so control it there.